**Auto** is a permission mode in unified Claude (chat and Claude Cowork in one conversation) in which Claude continues working without pausing to ask about each step. Automated safety checks run before it takes most actions. A connector tool that is set to **Needs approval** can run in Auto without asking you, unless a check flags the action. Since Auto can be the default on Pro, Max, Ultra, and Team plans, look at the setting before you start a task.